A report is visible in a claude.ai chat, yet the matching message from the Claude Compliance API lists no artifact for it. Look in that message's `content`, which may hold the report's text. For Claude Enterprise chats fetched with Get chat messages, this can occur with reports from Claude's Research feature: such a report can be absent from `artifacts`, the array of versioned documents, and its text is carried in `content` instead.